**Getting a 400 in my tool loop. Order is: tool result, reminder, second tool result. Why?**

Your second tool result is a `user` message sitting directly after the reminder, and the Claude Messages API rejects that. A turn-scoped system message (`clear_at: "next_user_message"`, beta header `mid-conversation-system-clear-at-2026-08-21`) obeys the same placement rules as any system message with content, even after a later user message has cleared it and it no longer renders. An `assistant` turn has to separate it from the next user message.

Group the round's results into one user message, then add reminders:

```json
[
  {
    "role": "user",
    "content": [
      { "type": "tool_result", "tool_use_id": "toolu_02", "content": "..." },
      { "type": "tool_result", "tool_use_id": "toolu_03", "content": "..." }
    ]
  },
  {
    "role": "system",
    "clear_at": "next_user_message",
    "content": "Request independent reads in one turn."
  }
]
```